**Can I save a step and delete the External Storage while workspaces still write to the bucket? I figured that would detach them automatically.**

It won't. For a customer-owned S3 bucket in Enterprise Frontier Safeguards (EFS, in beta), Anthropic refuses an Admin API delete of the External Storage, its record of the bucket, while the bucket's status is `active`. Detach the bucket from every workspace first; after the last detach, the status becomes `draining`.

A second block is easy to overlook. If your organization's policy lists this bucket, Anthropic refuses the delete until the bucket is removed from the policy. Check both the status and the policy before sending the request.